After adding one new reviewer agent for bulk jobs, a knitting-pattern marketplace finds that its two older reviewers are no longer listed. The developer had sent only the newcomer, expecting it to be appended.

Claude Managed Agents (beta) merges an `agents.update()` into an existing `multiagent_20261001` block level by level, but three things replace what is stored:

1. A `predefined_agents` list replaces the stored list. This is what happened here, and the fix is to send all three reviewers.
2. A member, such as `workflows`, sent with a `type` other than the stored one (`disabled` to `enabled`, say) is replaced whole, so its `inline_agents` and `predefined_agents` need to be sent with it.
3. An update that changes the `multiagent` block's type replaces the whole block.

Outside these cases, an omitted key keeps its stored value.